**How Redshift result rows are typed and paged**

A row containing the number 42, the text "foo" and a NULL arrives from the Amazon Redshift Data API as an array in which each value is wrapped in a typed field:

```json
[{"longValue": 42}, {"stringValue": "foo"}, {"isNull": true}]
```

Rows of this kind fill `Records`, next to `ColumnMetadata`, `TotalNumRows` and a `NextToken` that the caller sends back with the statement `Id` to page further. The action that returns them is `GetStatementResult`, listed in the action reference of the redshift plugin in Anthropic's claude-tag-plugins repository.